Organization SSO (single sign-on) hardens the administrative side of MCP tunnels on Claude Platform, which are in research preview. Tunnels, federation rules and service accounts are all managed in the Claude Console. With SSO enabled, the identity provider's session controls are enforced on the admins who are able to change any of those three.